SEP-2575 is the Model Context Protocol (MCP) proposal that removes the `initialize` handshake and carries the protocol version and capabilities on each request instead. It does not remove sessions. That step is explicitly deferred to SEP-2567, created on 2026-03-11, which eliminates the session concept along with the `Mcp-Session-Id` header. The two proposals are complementary, and together they make MCP stateless at the protocol layer.